An online tutoring team has a spreadsheet of ideas for lowering its Claude API spend. Guesses from reading code sit beside numbers from real runs, and nobody can tell which ideas risk worse lessons.

A report from the `/claude-api cost-optimize` workflow organizes such ideas as a ranked shortlist table with these required columns:

```
Lever | Type (free win / tradeoff) | Savings ceiling | Data source (measured / usage logs / code estimate)
```

A lever is one cost-reducing technique. The type column separates free wins, which lower cost without lowering output quality (prompt caching, for example), from tradeoffs, which exchange cost for intelligence (effort or model choice). The data source column shows whether a figure was measured, drawn from usage logs or estimated from code. The savings ceiling is stated in the unit tier that the available data supports.